**We have a Claude Desktop installer sitting in our software library from a while ago. Can I reuse it for the Claude for Government rollout?**

Check its version first. Administrators connecting Claude Desktop to Claude for Government should deploy version 3.1623.4 or later, so replace the package if it is older than that. The macOS deployment guide (https://support.claude.com/en/articles/12611117-deploy-claude-desktop-for-macos) and the Windows deployment guide (https://support.claude.com/en/articles/12622703-deploy-claude-desktop-for-windows) cover where to download the installer and how to distribute it.

The version is one requirement, and the device is another. Each machine has to meet the Claude Desktop system requirements, which set out the device requirements for macOS and Windows. For a Windows fleet, also work through the Windows fleet checklist.